An analytics manager at a furniture retailer spends her mornings switching between a chat with Claude and the platform her team uses to watch over its data. She wonders whether that platform can be connected to Claude, and where she would find the connection.

Her team uses Monte Carlo, and Monte Carlo has a listing in the Claude marketplace at claude.com/marketplace/plugins/monte-carlo. The listing describes it in four words: "Data & AI observability". On that page is an "Add to Claude" link, which opens in a new tab, and that link is how she adds Monte Carlo to Claude. The listing presents the Monte Carlo MCP server as giving Claude direct access to her data & AI observability platform, and it names the tools the server provides, from getAlerts to getCurrentTime.